**Q: I'm fairly new to Claude Code and use it in VS Code. What happens to a really long conversation if I walk away from it for a while?**

Version 2.1.314 of Claude Code added idle compaction to VS Code and to the Code tab in Claude Desktop. Compaction here means summarizing a conversation. When a conversation of 200K+ tokens is left idle, it is summarized. Two conditions are worth separating. The size and the idleness are what cause the summary to be written. The prompt cache decides whether it gets used: the summary is used on your next message if the prompt cache has expired by then.